`MyMeetingListener`, the `IMeetingServiceEvent` listener in the Windows Meeting SDK example of the Zoom plugin for Claude (`anthropics/knowledge-work-plugins`), puts its logic in `onMeetingStatusChanged`. It also overrides seven other callbacks with empty bodies, plus an eighth that is compiled only when `WIN32` is defined.

```cpp
void onMeetingStatisticsWarningNotification(StatisticsWarningType type) override {}
void onMeetingParameterNotification(const MeetingParameter* param) override {}
void onSuspendParticipantsActivities() override {}
void onAICompanionActiveChangeNotice(bool active) override {}
void onMeetingTopicChanged(const zchar_t* topic) override {}
void onMeetingFullToWatchLiveStream(const zchar_t* url) override {}
void onUserNetworkStatusChanged(MeetingComponentType type, ConnectionQuality quality,
                                 unsigned int userId, bool uplink) override {}
#if defined(WIN32)
void onAppSignalPanelUpdated(IMeetingAppSignalHandler* handler) override {}
#endif
```